**Decision guide: does a task match the GrowthX plugin for Claude?**

Someone weighing the GrowthX plugin can compare the job at hand with the tasks named in its entry in the Claude plugin marketplace. Each answer below reflects what that marketplace listing claims.

**The job is producing or revising written content.** Briefs and articles are the two kinds of writing that the listing names, and it covers both writing them and editing them.

**A draft exists and has to be reviewed.** The plugin is listed as checking drafts against the Learned Rules, which is the listing's name for rules that belong to the workspace.

**The Context has fallen out of date.** Keeping the Context current is one of the stated uses. Context, like Learned Rules, appears in the listing as a capitalized name.

**The work is about direction rather than a single article.** Planning the strategy is included among the plugin's tasks.

**The question concerns the site or its reporting.** The listing says that the plugin is used to analyze the site and to read reports.

One condition is common to all of these cases: the tasks are carried out through the GrowthX connector. That holds for editing an article or checking a draft against the Learned Rules just as it does for strategy planning, site analysis, reading reports or updating the Context.

The plugin's marketplace page is claude.com/marketplace/plugins/growthx, where it is titled GrowthX and described as "GrowthX for Claude."